**Q: Claude Code Security webhook secret rotation: logged anywhere?**

It is. The Claude Compliance API activity feed records a `claude_code_security_webhook_secret_updated` activity when the HMAC signing secret for a Claude Code Security webhook is rotated. The required `webhook_id` field tells you which webhook was affected, and the required `actor` field tells you who or what did it. Optional fields include `created_at` and a nullable `scan_project_id`.

Rotation has its own activity type, separate from `claude_code_security_webhook_updated`, so filter on it directly:

```
GET /v1/compliance/activities?activity_types[]=claude_code_security_webhook_secret_updated
```

A page can hold fewer than `limit` activities while `has_more` is `true`, so keep paging until `has_more` is `false`.